As the admin of a busy game-engine repository, Devraj gets asked several times a week to clear an old approving review from Claude by hand. Each request comes from a developer whose **Claude Approvals** check reads **Claude's approval still stands; dismiss it**, the title that Claude Approvals uses when GitHub didn't let it dismiss Claude's review.

A GitHub setting makes that title appear less often. A repository admin such as Devraj can turn on **Dismiss stale pull request approvals when new commits are pushed**.

The setting has a cost that he should weigh first. It isn't limited to Claude's review: GitHub then dismisses everyone's earlier approvals on most pushes, so human reviewers may have to approve again after an author adds commits. It also reduces how often the title shows up rather than promising to end it.